A clinical data manager worries that a headache could be counted twice, once when a participant mentions it unprompted and again when staff ask about headaches directly. Section 8.3.4 of the clinical trial protocol template in Anthropic's anthropics/healthcare repository, part of the clinical-trial-protocol skill, addresses this risk. It tells writers to plan the reporting and data collection system to avoid double capture, meaning one event recorded both as an unsolicited and as a solicited adverse event (AE).

Solicited events are those specifically asked about, and unsolicited events arise without prompting or from a general question. The protocol should describe which AEs will be collected as solicited events and how unsolicited events will be captured. It should also include the time period of collection, for example Days 0-28, and note how long serious adverse events (SAEs) are collected, which is usually through the entire study.